The compiler reports `cannot find symbol` in a Java research assistant for a museum's curators. The developer wanted old tool uses cleared from the Claude conversation once the input reached a certain size, so she guessed at a one-line setter and wrote `.inputTokensTrigger(N)` on the edit builder.

That shortcut does not exist. In the Claude API Java SDK, context editing is a beta feature, called through `client.beta().messages()` and configured with `.contextManagement(BetaContextManagementConfig.builder()...)`. Its edit strategy, here a `BetaClearToolUses20250919Edit`, takes a trigger: the condition that sets off the edit. The trigger is an object of its own type, `BetaInputTokensTrigger`.

The fix has two steps. She builds the `BetaInputTokensTrigger` separately, then passes it to the edit's builder. Running `javap` on the edit and trigger classes shows the exact setter names.